**How do I dial Claude Opus 5.6's reasoning up or down from Python?**

Use effort, which controls thinking depth. In the Claude API Python SDK it goes in its own `output_config` argument to `client.messages.create`, alongside `thinking` and not nested inside it. Five levels exist: `low`, `medium`, `high`, `xhigh` and `max`. Claude Opus 5.6 uses `medium` when you don't specify one. The call below requests `high` effort and also opts in to summarized thinking text:

```python
response = client.messages.create(
    model="claude-opus-5-6",
    max_tokens=16000,
    thinking={"type": "adaptive", "display": "summarized"},
    output_config={"effort": "high"},
    messages=[{"role": "user", "content": "What is 27 * 453?"}]
)
```